During code review of a gym's class-scheduling assistant, a teammate spots the Claude secret pasted as a string in the Python file, about to be committed.

The Anthropic Python SDK makes the pasted string unnecessary. Its client reads the API key from the `ANTHROPIC_API_KEY` environment variable by default, so the `api_key` argument can be left out:

```python
from anthropic import Anthropic

client = Anthropic()
```

This is the same as passing `api_key=os.environ.get("ANTHROPIC_API_KEY")` explicitly.

To supply the variable during development, the author can use the python-dotenv package with a `.env` file containing this line:

```
ANTHROPIC_API_KEY="my-anthropic-api-key"
```

With the value held in `.env`, loaded by python-dotenv, and that file left uncommitted, the scheduling assistant's API key isn't stored in source control.